fal Agent is a creative agent powered by Claude and built on fal, a generative media platform for AI image, video, audio and 3D applications. According to fal's Claude Marketplace listing, the agent has access to leading generative media models through fal's API. The same listing presents fal Agent to users as "your AI creative partner."